Newly hired at an architecture studio on a Claude Team plan, a project assistant hears that the studio has a ready-made proposal workflow for everyone, but it isn't switched on anywhere she looks. It is an organization skill, and on Team and Enterprise plans those are installed from the organization's directory:

1. In Cowork, click "Customize" in the left sidebar ("Explore" if you have the new look).
2. Click the "+" button to open the directory.
3. Click the Skills tab.
4. Find the skill and click "Install."

When proposal season ends and her sidebar feels cluttered, she can toggle the skill off, which removes it from the sidebar. The skill remains in the directory, where she can re-enable it later.